**Q: My script runs Claude Code with `-p` and never produces an artifact, though interactive sessions do. Why the difference?**

Artifacts, the live pages Claude Code publishes to claude.ai, are off by default when you run Claude Code with the `-p` flag from your own terminal or scripts. Several other contexts share that default: the Agent SDK, the GitHub Action, and MCP-server contexts. Artifacts are also off by default when the `CLAUDE_CODE_DISABLE_NONESSENTIAL_TRAFFIC` variable is set, so check your environment for it if an interactive session stops publishing as well. Organizations that use customer-managed encryption keys (CMEK) have artifacts off by default too.